**Q: Loading a self-hosted Claude Managed Agents backup with Docker Compose: should I fill in my own Postgres user and database name, and how do I know it worked?**

Keep `$POSTGRES_USER` and `$POSTGRES_DB` exactly as written, because the container supplies their values. Replace only the key and backup file names with your paths. Run this from the old Compose directory with just the database running:

```bash
docker compose exec -T postgres sh -c 'psql -U "$POSTGRES_USER" -d postgres \
    -c "DROP DATABASE IF EXISTS ${POSTGRES_DB}_restored" -c "CREATE DATABASE ${POSTGRES_DB}_restored"' \
  && age -d -i cma-backup.agekey cma_server-<old-version>.dump.age \
  | docker compose exec -T postgres sh -c 'pg_restore -U "$POSTGRES_USER" -d "${POSTGRES_DB}_restored" --no-owner --exit-on-error'
```

This creates a second database and loads the decrypted backup into it. It worked if you see `DROP DATABASE` and `CREATE DATABASE` and no error follows. Otherwise, correct the cause and run the same command again.